**Spreadsheets, slide decks and a house procedure**

A property management company wants its Claude assistant to produce monthly Excel summaries and PowerPoint decks for building owners. It should also follow the company's own move-out inspection procedure, which includes a small script. The developer's draft has a keyword router that decides which block of instructions to paste into each request.

Agent Skills on Claude Platform cover both needs. A Skill is a reusable package of instructions, metadata and optional scripts, and Claude uses it automatically when it is relevant to a task, so the router has nothing left to do. For the office files, Anthropic offers pre-built Agent Skills for PowerPoint, Excel, Word and PDF. For the inspection procedure, the developer writes a Custom Skill that holds the instructions and the script, then uploads it to the company's workspace.